Accepting or rejecting Claude's edits one by one is possible when Claude revises markup that a counterparty, the other party to a document, has sent over. The edits appear as tracked changes, and they are all listed in a single place. Anthropic added this behavior to Claude for Word and announced it in the Claude changelog.